**Of Opus 4.6, 4.7, 4.8 and 5 on Bedrock, which can I call with `jp.` in front?**

Two of the four. On Amazon Bedrock's `bedrock-runtime` endpoint, Claude Opus 4.8 (`anthropic.claude-opus-4-8`) and Claude Opus 4.7 (`anthropic.claude-opus-4-7`) take every listed routing prefix: `global`, `us`, `eu`, `jp` and `au`. Claude Opus 5 (`anthropic.claude-opus-5`) and Claude Opus 4.6 stop at four, namely `global`, `us`, `eu` and `au`, with no `jp`. Watch the spelling for Claude Opus 4.6, since its base ID ends in `-v1`: `anthropic.claude-opus-4-6-v1`, which gives inference profile IDs like `au.anthropic.claude-opus-4-6-v1`. AWS adds prefixes over time, and its Anthropic model cards can show a different set.